When Office or the Claude for M365 add-in closes in the middle of a tool call, the call's crash-detection record can be left on the device instead of being removed at the end of the call as usual. Cleanup happens the next time a Claude for M365 add-in sharing that store opens. Any record whose call started over 10 minutes before is reported in a usage event, counted in a metric, and then erased. These records are held in the store called `claude-office-inflight`.